Having a hook call a tool on an MCP server directly became possible in Claude Code 2.1.118, which was released on April 23, 2026. The capability was selected through the hook's `type` field. To make a Claude Code hook invoke an MCP tool, its definition used the value `mcp_tool`, written like this:

```json
"type": "mcp_tool"
```